If rejoining or resuming fails in a Zoom Contact Center integration on Android, two areas deserve a check for a mismatch: the lifecycle callbacks and the deep-link/scheme configuration. That guidance is one of three symptom-to-cause entries in the fast decision tree of the Contact Center Android 5-Minute Preflight Runbook, which the Zoom plugin for Claude provides for use before deep debugging.